**Step 6 of data-consolidate: mismatch classes**

Step 6 of the `data-consolidate` skill in Claude for Manufacturing puts every unmatched record into one of eight mismatch classes, defined in `reference/mismatch-classes.md`. Each class is reported separately, with counts and example rows. The date window class is checked first. It explains most large mismatch counts, and reporting the other seven on top of an unnoticed window gap sends someone chasing problems that do not exist.